`request_id` is the field in a Claude API error response body that identifies the failed call. It repeats the value of the `request-id` HTTP header, which the API attaches to every response and which is unique to that request. A typical value looks like `req_018EeWyXxfu5pfWkrYcMdjWG`. Because the body and the header carry the same identifier on an error, either one can be copied into a support message, where it helps get the issue resolved quickly.